Claude Code subagents, isolated Claude instances with their own context windows, suit research-heavy tasks, according to Anthropic's guide. The signal is that gathering context requires reading dozens of files; the main conversation then stays clean and receives synthesized findings instead of raw content. The guide also recommends parallel subagents when sub-tasks have no dependencies between them, such as fixing errors across several files, because three subagents working simultaneously generally finish in less time.